A platform team is retiring the server that receives activity logs about Claude usage, and its administrator wants the organization to stop sending data there.

For Cowork's OpenTelemetry monitoring (Team and Enterprise plans), the tool is the **Clear** button under **Monitoring** in **Organization settings > Data and privacy**. It removes the collector settings. If the organization sees the **Content capture** checkboxes, which choose what events carry beyond metadata, it removes that selection as well.

New chats and new Cowork sessions in the cloud then send no events. Laptops and desktops lag behind: new Cowork sessions on a user's computer send none only once Claude Desktop has loaded the change. Until then, they can still send events to the removed collector. Sessions and chats that already started can also keep sending.